**What order should I unpack a bash code execution result in?**

*Anthropic Go SDK. I've matched a `BashCodeExecutionToolResultBlock` as `b` and want stdout plus any charts Claude saved. Where do I start?*

Start with `b.Content.Type`. `b.Content` is a union, so the type tells you whether you hold a normal result or an error. After that, collect files from `b.Content.Content`, where each file that Claude wrote has one `FileID`:

```go
case anthropic.BashCodeExecutionToolResultBlock:
    if b.Content.Type == "bash_code_execution_result" {
        fmt.Println("stdout:", b.Content.Stdout, "exit:", b.Content.ReturnCode)
        for _, output := range b.Content.Content {
            fileIDs = append(fileIDs, output.FileID)
        }
    } else {
        fmt.Println("error:", b.Content.ErrorCode)
    }
```

This block is what the non-beta `CodeExecutionTool20260521Param` returns. Each collected ID can be fetched with `client.Files.Download(ctx, id, anthropic.FileDownloadParams{})`.